**Setting `CLAUDE_CODE_GIT_BASH_PATH`**

`CLAUDE_CODE_GIT_BASH_PATH` tells Claude Code on Windows which Git installation's bash to use. Run `where.exe git` in PowerShell to find the installation, then put the path of its `bin\bash.exe` in the `env` block of your settings.json file:

```json
{
  "env": {
    "CLAUDE_CODE_GIT_BASH_PATH": "C:\\Program Files\\Git\\bin\\bash.exe"
  }
}
```

The value is the `bin\bash.exe` inside the installation, not the `git` executable itself, and backslashes are doubled because the file is JSON.